**Q: Every night I summarize the day's support tickets with the Claude API, and nobody reads the results until morning. Is there a cheaper route than normal requests?**

Yes: send that job through the Message Batches API, which costs 50 percent less. It suits work that doesn't need an immediate response, and overnight summaries read the next morning fit that description.

If you pay with the monthly API credits included in a Claude Max, Ultra, or Team plan, moving the job to batches means it draws fewer credits from your linked Claude Console organization's balance. Leave anything where a person is waiting on the reply as a regular request, because the batch route is meant for tasks that can wait.